A web agency developer copies working Zoom video code from a project that installed the library as a package into a plain page that loads it from a hosted script. The copied code no longer finds the object it expects, and on some page loads it seems to run too early.

The Video SDK runbook in the Zoom plugin, a partner-built plugin in Anthropic's `knowledge-work-plugins` repository, tells developers to confirm the delivery method. The SDK global, the top-level name that code uses to reach the Zoom Video SDK, differs between npm and CDN delivery: `ZoomVideo` versus `WebVideoSDK.default`. The developer should check which of the two names the copied code uses against how the page now loads the SDK.

For the timing problem, the runbook says that CDN/module setups should guard for SDK-load race conditions, where app code runs before the SDK has loaded.